When a Claude Managed Agents (beta) agent should pass a well-scoped task to a cheaper worker, or to a specialist with a different system prompt and different tools, it needs a list of agents it may delegate to. Each delegate runs in a separate session thread, so its work can be watched by listing the threads and streaming the one of interest. That list is called the roster, and on the `multiagent_20261001` type it is written as `subagents.predefined_agents`. Using one still leaves room for an advisor on the same agent.